The `speed` field of a Claude API `fallbacks` entry (`BetaFallbackParam`) sets the inference speed mode for that fallback attempt. It is optional and takes `"standard"`, `"fast"` or null. With the `server-side-fallback-2026-07-01` beta header, leaving it out makes the attempt run at `fast` speed only when the request sets `speed` to `fast` and the organization can use fast mode on the entry's `model`. Otherwise, or when the field is set to `null`, the attempt runs at `standard` speed.

```
speed: optional "standard" or "fast" or null
```